"Everything in version control" is the rule at a robotics startup, so an engineer sets out to capture every option for Claude in Slack in one file and apply it from the deployment pipeline, company-wide defaults included.

The pipeline can cover part of this through the Claude Tag API, a beta available only to Claude Enterprise organizations. The API can change six Claude Tag settings. Any Claude Tag setting that isn't one of those six is changed in claude.ai. The organization's Slack defaults, found on the **Slack** page in Claude Tag settings, also stay in claude.ai.

The engineer's file works best in two parts. One part holds the six API-managed settings, which the pipeline applies with an Enterprise Admin API key that has the `write:claude_tag` scope. The other records the intended Slack defaults and remaining settings as notes for a person to enter in claude.ai.